A prompt for a vulnerability discovery agent should say why the scan is happening, what system it covers and what a finding that matters looks like, while the method is left to the model. When prior CVEs or the codebase's language point to one vulnerability class, the prompt can request it and describe its behavior and usual location. The report format should be predefined, with fields like rationale, finding, impact and severity sequenced so each builds on the last, plus an early exit for weak findings. These tips come from Anthropic's May 2026 guide "Using LLMs to secure source code."